# Troubleshooting: background command messages in Claude Code

**`Command did not complete within its 120s timeout and was moved to the background`**

A foreground command hit its timeout, and Claude Code moved it to the background, where it keeps running. The seconds match whichever timeout applied. The task ID follows, along with the path of the file that receives the output. If you'd prefer a timed-out command to stop, set `CLAUDE_CODE_DISABLE_BACKGROUND_TASKS=1`. Running in bare mode also disables this auto-backgrounding.

**`Command was moved to the background (ID: <id>) after running for 180s`**

This move happened ahead of the timeout. In an interactive session, a command run by a background subagent can be moved once it has run for 3 minutes, even though its timeout hasn't arrived.

**`Session cwd remains <dir>; directory changes made by the backgrounded command do not apply to subsequent commands.`**

The command included `cd`, `pushd`, `popd`, or `chdir` and is still running in the background. Its directory change stays with it. If `cd web && npm run build` ends up in the background, the next command starts in the session's existing working directory and not in `web`.

**`Background command "<description>" was stopped after reaching its background time limit`**

Claude Code ended a command that had used up its time in the background. That limit applies in unattended sessions, such as a run with the `-p` flag, an Agent SDK application, a CI job, or a cloud session. Claude can launch the command a second time and pass a longer `timeout`.